# Questions and answers: rolling back a Claude Enterprise plugin

**How do I return members to an earlier version?**
With the Plugins API, send `POST /v1/organizations/plugins/{plugin_id}` and set `served_version_id`, the version members receive, to the earlier version. This works for organization-owned plugins. Rolling forward is the same request with a later version.

**Will the plugin follow the newest version again afterwards?**
No. Choosing a version through that endpoint pins the plugin, and `served_version_pinned` stays `true` permanently. An administrator's choice in claude.ai pins it too, as does a completed publish into the plugin by a member or an administrator. You can move the pin or repeat it on the same version, but you cannot remove it.

**Can the content scan block my rollback target?**
Yes, while content scanning (a claude.ai organization setting) is on. Changing to a version returns `400 scan_failed` when its `content_scan` is `completed` with assessment `fail` or `unknown`, or `errored` for a reason other than `scan_unavailable`. A scan still `processing` returns `409 scan_pending`. In all these states the plugin is withheld from members while that version is served.

**Which targets are accepted?**
A version whose scan is `completed` with `pass` or `warn` is allowed and not withheld. So is one with `content_scan: null`, which was never scanned.

**Why did the request return `503`?**
If the target's scan is `errored` with `reason` `scan_unavailable`, the request rechecks it, and `503` means the result is still unavailable. The recheck determines the response, which is `400 scan_failed` when the scan could not run. In this scan state, the API response does not tell you whether the plugin is being withheld.